# Support case: recovering a stalled conversation in Claude Desktop on 3P

**Report.** Two users at a company running Claude Desktop on third-party (3P) through an LLM gateway open tickets. One, working in the Claude tab, sees `Your context window is full`. The other, on a version earlier than 2.37337, has a task that shows `This conversation is too long to continue. Start a new session, or remove some tools to free up space.` Both messages describe the same failure: compaction, which summarizes a conversation to shorten it, didn't complete because its summary request failed.

**Diagnosis.** The gateway's logs show `403` for the first user's summary request. A `401`, `402`, or `403` has two possible causes. An expired gateway credential calls for signing in again or issuing a new key, and a spent quota for the user calls for raising the quota. Here the quota is spent. The second user's request got `400` with the gateway's own error text, so the gateway rejected it, in this case on its own request-size limit. Such a limit, or a token limit of the gateway's own, should be raised or removed for these requests.

**While waiting.** The first user selects **Go back**, which removes her last message and puts its text in the message box again. She trims it and continues with a smaller request.

**After the fixes.** Neither conversation is lost, and the next message in the same session retries compaction. On the card in the Claude tab, **Try again** compacts the conversation and finishes the turn that stopped. Code sessions make their own attempt first, running `/compact` up to two times before the card appears, and Claude continues with no user action if one run succeeds.